When neither the last 24 hours nor the last 7 days is the right period to catch up on, a user of Anthropic's Enterprise Search plugin can pick the starting point of a digest. That starting point may be a relative day, as in `--since yesterday` or `--since Monday`, or a written date, as in `--since 2025-01-20`. All three forms use the `--since` flag of the plugin's digest command, which summarizes activity across connected tools.